A board-game rules helper is being built in TypeScript, and its author wants two things from AWS: answers from Claude Opus 4.6, and a startup check that lists which models are available. Those needs take two packages.

For calling Claude on Amazon Bedrock's `bedrock-runtime` endpoint, the Anthropic TypeScript SDK is installed like this:

```bash
npm install @anthropic-ai/bedrock-sdk@0
```

The `@0` selects the last major version before API version `2026-10-21`. Claude models numbered 4.6 or lower, Claude Opus 4.6 among them, don't support `2026-10-21` on Bedrock, and requests that send it can return a 400 error.

Anthropic's example for listing available models also relies on AWS's own Bedrock client, which is a separate install:

```bash
npm install @aws-sdk/client-bedrock
```

The author keeps the Anthropic package pinned so that a later install doesn't upgrade it.